**Q: I'm new to writing Claude Code plugins, and my deployment runs across a few different slash commands. Where am I supposed to keep track of how far along it is?**

Put it in a plugin-specific `.local.md` file. That is the recommendation of the advanced-workflows reference in the command-development skill of Anthropic's plugin-dev plugin, whose template is named `.claude/plugin-name-workflow.local.md`. The file opens with YAML frontmatter, a block of key-value fields between `---` lines:

```markdown
---
workflow: deployment
stage: testing
started: 2025-01-15T10:30:00Z
environment: staging
branch: feature/new-api
commit: abc123def
tests_passed: false
build_complete: false
---
```

Below the frontmatter, a Markdown body lists the current stage, the completed steps and the pending steps. In the template, testing is in progress while build, deploy and smoke tests are still pending.